"Your customer manages" is one of two options in Anthropic's Enterprise Frontier Safeguards zero data retention (EFS ZDR) for products built on Claude. The customer stores safety data in its own cloud account, and its team reviews Safety Cases, the potential risks flagged by automated safety monitoring. This takes more setup and gives the customer more control. The team at the company building the product can see only the Safety Cases, which don't include the customer's inputs and outputs. With this option, the customer has EFS ZDR.